**We already handle `pause_turn` and `tool_use` stops the way the tool guides describe. After enabling resumption, which instructions win? And what terms cover this feature?**

The Resumable Messages rules win. For any Claude API request that enables `resumption`, they replace the steps that other features give for the same stop. Your existing handlers need a second path for those requests. For instance, a `pause_turn` response is resumed with its token.

On terms: Resumable Messages is a beta feature, using the `resumption-2026-10-08` header. It is provided under your agreement with Anthropic, such as the Commercial Terms of Service, together with the Beta Services section of the Service Specific Terms.